A fundraiser deciding whether to pursue a grant can forward the RFP (request for proposals) to Claude and learn about eligibility, requirements, and what it would take to compete. Earlier in the cycle comes cited research on donors, foundations, companies, and open grants. Later come a requirements list, a first draft built from the nonprofit's own material, and grant reports with sourced figures. Briefs before funder calls, write-ups and thank-you notes after them, donor updates, and stewardship plans for re-engaging donors keep relationships warm. The Claude for Nonprofits plugin calls these skills "Fund your mission."